`where.exe claude` on Windows can print `INFO: Could not find files for the given pattern(s).`, which is the cue to check whether Claude Code is installed. Two other Windows messages depend on timing. If `'claude' is not recognized` or `Couldn't start C:\Users\you\.local\bin\claude.exe` appears right after an update, restore `claude.exe` from its backup. When the `Couldn't start` message appears at any other time, follow the fix that the message itself gives.